An old configuration that still points at a mid-2025-dated Opus ID such as `claude-opus-4-20250514` or `claude-opus-4-1-20250805` needs a new value on the Claude API. Those IDs belong to Claude Opus 4 (4.0) and Claude Opus 4.1, and both models are retired there, though Amazon Bedrock and Claude Models on Google Cloud (Google managed) follow their own schedules. The model to suggest for either one is Claude Opus 5.6, `claude-opus-5-6`.